Survey Management, a group under Zoom Account in the Zoom plugin's granular scopes reference (anthropics/knowledge-work-plugins), contains four endpoints, all of them read operations. Each is listed only with an `:admin` scope and a `:master` scope, never an unsuffixed one. The scope stems, to which the suffix is added, are:

```
Get survey info        survey_management:read:survey
Get survey instances   survey_management:read:list_survey_instances
Get survey answers     survey_management:read:list_survey_answers
Get surveys            survey_management:read:list_surveys
```